**Comparing impact profiles: discoveries and tools**

The Optimization Function Selection skill, part of the bio-research plugin in Anthropic's anthropics/knowledge-work-plugins repository, uses real examples to show how projects earn impact. Basic science is judged on how much was learned and how general the object of study is. Technology is judged on how widely it is used and how critical it is for an application.

| Example | Framework | Profile given by the skill |
|---|---|---|
| Ribosome stalling complex | Basic science | High generality, medium learning |
| Oxytricha germ-line nucleus | Basic science | Medium generality, high learning |
| RNA interference, biomolecular condensates | Basic science | High on both axes (landmark) |
| BLAST | Technology | Widely used, not critical |
| Cryo-electron tomography | Technology | Not widely used, highly critical |
| GFP, CRISPR, AlphaFold, lentiviral delivery, cell sorting, massively parallel sequencing | Technology | High on both axes (game-changing) |

The two single-axis discoveries score for opposite reasons. The ribosome stalling complex updates understanding of translation, a fundamental process, and scores well because translation is universal. The genomic acrobatics of Oxytricha may not be common to other organisms, but the elegant mapping taught a great deal, and it may yield genome-editing tools as a bonus.

A similar contrast separates the two single-axis tools. BLAST appears in countless projects and is rarely the critical tool, yet its cumulative impact is enormous. Cryo-electron tomography is too complicated for broad adoption, but it generates data that is impossible to get otherwise.

For the landmark discoveries, the skill adds a caution: such projects are rare, and a scientist should not expect every project to land there, though each should aim to score well on at least one axis. Among the game-changing tools, it calls GFP, CRISPR and AlphaFold "the famous ones."